**Why a newly loaded mod theme can be audible right away**

Someone who turned on sound for one theme in the Claude Desktop app's Code tab will hear the next theme too, because the setting carries across sessions and themes on the same device. Only three things end it: the user turning it off, signing out, or switching accounts. Before the first press of the speaker button, nothing plays. Authors of Claude Code mods (v2.1.329 or later for sound) handle this through `gain`, the 0-to-1 loudness of a layer in the `sound` passed to `$.theme.set`, choosing a level that suits immediate playback.

```javascript
layers: [{ wave: 'brown', drone: true, gain: 0.2 }]
```